Is there a way to send Claude API requests from a shell without composing JSON manually, as `curl` requires? There is: supply typed flags, feed YAML on standard input, or provide a YAML or JSON file, and let the tool handle the request body. The tool with these input options is the `ant` CLI, and a flag-based call looks like this:

```bash
ant messages create \
  --model claude-opus-5-6 \
  --max-tokens 1024 \
  --message '{role: user, content: "Hello, Claude"}'
```